The proposal-builder skill in Anthropic's Small Business plugin calls for plain language throughout a proposal, on the grounds that small-business owners sell to people reading on a phone between jobs. It also rules out standard proposal padding: no mission statement, no "why choose us" section and no stock photos of handshakes. The skill reasons that these owners win on being clear and being responsive, and that a padded document undercuts both.